**Fast mode on Claude Opus 4.7 is going away. Will it just drop to standard speed the way Claude Opus 4.6 did?**

No, and the difference can break your code. Fast mode for Claude Opus 4.7 was deprecated on June 25, 2026, with removal set for July 24, 2026. After that removal, a request to `claude-opus-4-7` with `speed: "fast"` returns an error. Claude Opus 4.6 was handled more gently: `claude-opus-4-6` accepts the same setting without an error and runs at standard speed. Don't count on that fallback for Claude Opus 4.7. The migration path is fast mode for Claude Opus 4.8.